**Q: I run several Claude Code sessions that message each other. When a pile of messages arrives, will Claude drop what it's doing? And how do I read a held message that's too long for the prompt?**

Claude Code 2.1.361 (January 6, 2027) improved both situations. When many messages arrive from other sessions, Claude now finishes its current task and lets scheduled tasks start before answering them.

For a message held from another Claude session, the prompt shows as much of the message as fits, and Ctrl+O shows more. A key press or a click restarts the `dialogExpiry` wait, so interacting with the prompt gives you more time to read.